A pub quiz generator shows hosts a notice when the agent turns down a topic. One host says a round never appeared and no notice came. The logs show a fact-checking job running at that time and a quick follow-up message from the host.

That sequence can hide a refusal in Claude Managed Agents (beta) when the session uses async tools, where the agent's tool calls run in scripts. A refusal is reported only by an idle event. While a script works, the thread stays `running`, so nothing reports it yet. If the agent reads a message before the thread goes idle, no event reports the refusal at all.

The developer should read refusals from `stop_details` on idle events and treat that record as incomplete. The absence of a report doesn't prove that the agent accepted the request.